**Our team sets effort to `max` on every Claude API agent, on the theory that higher is always better. Should we keep doing that?**

Keep `max` for the jobs that justify it. Effort, set through `output_config`, trades thoroughness against token efficiency, so the highest value isn't automatically the best fit. The `medium` value is often a favorable balance between the two:

```json
{
  "output_config": {"effort": "medium"}
}
```

Choose `max` when correctness matters more than cost:

```json
{
  "output_config": {"effort": "max"}
}
```

A practical way to decide is to ask, for each agent, whether correctness outweighs cost for its task. Where it does, `max` is the right value. For the rest, consider `medium`. Check that the model each agent calls supports the effort value you pick.